**Q: I'm new to the StockPilot workshop and haven't seen any output yet. What does the report from the weekly-report skill look like overall?**

It is a markdown document with a title line and four sections. The weekly-report skill in anthropics/cwc-workshops gives a template whose headings are:

```markdown
# Inventory Report — {{warehouse or "All Warehouses"}} — week of {{date}}

## Stockouts (on_hand = 0)
## Low Stock (below reorder point)
## Open POs
## Forecast Risk
```

The title names the warehouse being reported on, or "All Warehouses", along with the week's date. Stockouts covers items with nothing on hand, and Low Stock covers items under their reorder point. Open POs lists open purchase orders, and Forecast Risk comes last.